Faster hiring for employers and career advancement for job seekers are the two goals behind one recruiting company's use of Claude. That company is Braintrust, a small North American business that runs an AI-powered recruiting platform. Anthropic's case study of Braintrust names the Claude Platform as the product through which the company accesses Claude.